**A colleague says we can dismiss `axt-verify` signature failures from February 2027 on if an ML-DSA-65 hash shows up in the output. True?**

No. Checkpoints of the Access Transparency transparency log (in beta) that are signed from February 5, 2027 carry the ML-DSA-65 key's hash as well as an ECDSA key's. On a signature failure, `axt-verify` prints the hash of every signature on the served checkpoint, so seeing that hash in the list is ordinary.

It never accounts for the failure unless your release has the ML-DSA-65 key built in. The upgrade fix applies only when the checkpoint has the ECDSA key published as signing on the run date and your release trusts a different ECDSA key. Every other signature failure is a security finding.